Before adding Claude as a login option to a connector, app or website, a developer should confirm which kind of organization they have. What's needed is one in Claude Console on `api.anthropic.com`, the first-party Claude API. That organization is a prerequisite on the developer's side for building Sign in with Claude, which is currently in beta.